**What is the Webull thing I saw in the Claude marketplace?**

It is a plugin listed in the Claude marketplace on claude.com, under the tagline "Your Global Multi-Asset Trading & Analysis Powerhouse". Its purpose is to connect your Webull account to Claude so that you can explore global financial markets through natural conversation. Once the account is connected, you put questions to Claude in ordinary language, and the plugin supplies tools for account information, market data and watchlists. The listing page carries an "Add to Claude" button, which opens in a new tab.